A video production assistant starts rendering jobs through async tools and keeps chatting while they run. To keep its message list short, the developer wrote a helper that deletes everything ahead of the newest automatic summary.

That helper is not always safe. The summaries come from threshold compaction, the beta Claude Messages API feature (`compact_20260112` edit, `compact-2026-01-12` header) that condenses older context into a `compaction` block at a token threshold. Generally, an application may either keep earlier messages or drop them manually. With async tools, a tool call can still be running at the `compaction` block, so only keeping the original messages is always safe.

The fix is to remove the helper and send the full list, including the `compaction` block. The API ignores content blocks before that block and handles removing the compacted content itself.